**Q: I'd love a concrete case. What did Warp's triage agent get wrong, and what did a useful correction look like?**

A: In Warp's demonstration on a sample GitHub issue, the triage agent's inner skill, the file holding its domain knowledge, did a solid job but missed one label. The label was "ready to spec," which signals that a contributor can start building product and technical specs against the issue. A maintainer on the Warp team caught the gap and left feedback directly on the issue, where the work was already happening. He explained both what he expected and why he expected it. Stating both made the feedback actionable and easy for the agent to absorb later.